Three intent classes exist for an early-reachable code path: intended-early when its function requires running ahead of a boundary, unintended-early when nothing requires that, and unknown, which is queued for the user. The choice must rest on recorded evidence. Beyond its class, each path's entry states which boundaries it precedes, what configuration it needs (or none), its sensitivity properties and its complexity numbers. The Claude Security plugin demands these details for every inventory item in its Early Reachability Audit.